**I'm switching my Linear bot from the old cookbook code to the claude-quickstarts version of the Claude Managed Agents example. I already registered a webhook with Anthropic. Do I need to touch it?**

You do, because the route changed. The old claude-cookbooks version of the Linear × Claude Managed Agents example used `/cma-webhook` as its Anthropic webhook route. The claude-quickstarts version uses this one:

```
/managed-agents/webhook
```

Anyone who set up the old version has to update the endpoint URL by hand. Open Claude Console → Manage → Webhooks and change the URL so that it uses `/managed-agents/webhook` in place of `/cma-webhook`.